A developer maintaining a trade-show news digest is filling in an upgrade checklist that compares old and new tool versions property by property. One line asks whether moving to a newer internet lookup version changes how it is classified for data retention.

It does by default. The Claude web search tool is eligible for Zero Data Retention (ZDR), with restrictions that apply to Covered Models. Versions `web_search_20260209` and later, however, are not eligible by default for Legacy ZDR, EFS ZDR or HIPAA readiness. The reason is dynamic filtering, in which Claude runs code to filter results before they enter its context window.

Dynamic filtering is switched off by setting `allowed_callers`, the field that controls how Claude calls the tool, on the Messages API tool definition. In JSON:

```json
{
  "type": "web_search_20260318",
  "name": "web_search",
  "allowed_callers": ["direct"]
}
```